**`BetaFederationIssuerPollStatus`**

`BetaFederationIssuerPollStatus` is an object in the Claude platform's beta organization API that gives the status of automatic JWKS polling for a federation issuer. The polling is the process in which Anthropic periodically fetches the issuer's signing keys in the background. The object's fields summarize the most recent of those fetches, so that the health of the issuer's JWKS endpoint can be monitored.